Amara is building an internal form for reviewers at a publishing house. After reading messages that Anthropic flagged, each reviewer has to record a finding. Her first sketch has a five-point scale from "fine" to "severe", and she wonders whether it will map onto what Anthropic accepts.

It won't map directly. In the Claude platform's beta Compliance API, a conclusion on flagged messages is a `BetaComplianceReviewDetermination`, and it has only two values:

- `"violation"`: the messages violated a policy.
- `"no_violation"`: the messages violated no policy.

Amara swaps the scale for two buttons, one for each value. The form passes the chosen string along as the `determination` field of the reviewer's conclusion on a message, spelled exactly as shown, with the underscore in `"no_violation"`.